The Claude Haiku 3.5-or-earlier migration path to Claude Haiku 5.5 builds on the Claude Haiku 4.5 path. Every change required of Claude Haiku 4.5 code applies first. On top of those, Messages API code coming from Claude Haiku 3.5 or Claude Haiku 3 handles two stop reasons, `refusal` and `model_context_window_exceeded`, has its prompts reviewed, and updates its model ID and tool versions.